Reading your Transcripts (readable copies of prompts and responses) and writing or altering your Safety Case Responses are beyond what Anthropic's identities can do in a customer-owned Amazon S3 or Google Cloud Storage bucket. Under Enterprise Frontier Safeguards, a beta feature, Anthropic is able to read the Safety Cases and Safety Case Responses stored there. When the bucket is on Amazon S3, that read access comes through the review role.